**Joining Claude API spans to your application's trace**

*Our service has its own OpenTelemetry traces, and there are spans for the Claude API side too. How do I get them into one tree when using the Anthropic TypeScript SDK, and what ends up as the parent of what?*

Make the SDK call while one of your own spans is active, for example inside the callback of `tracer.startActiveSpan`. The result has three levels. Your application's span is outermost, it contains the span for the SDK call, and the SDK span contains the Claude API span.

Two registrations support this in TypeScript alongside the tracer provider. A context manager, set with `context.setGlobalContextManager`, lets SDK spans nest under yours. A propagator, set with `propagation.setGlobalPropagator`, is what the SDK uses to send the `traceparent` and `baggage` headers with the request.